Every morning a product manager at a logistics startup opens a feed full of AI announcements and closes it feeling further behind. He wants to hear from someone who has dealt with that worry and still moved a real product forward.

One session at Code w/ Claude 2026 Tokyo addressed this: "How to integrate Claude into your daily life," presented in Japanese by Yuta Hayashi of Determinant, Inc. Its description named two themes. The first was how far the process of developing a product can be automated with Claude. The second was practical insight for getting past the anxiety caused by the flood of information in the AI era and putting that information to use in the product right in front of you. The second theme matches the manager's daily unease, and the first matches his job.